Protection from a CMEK key (customer-managed encryption key) on Claude Enterprise begins when the key is added. After **Encryption key configured.** appears for your AWS KMS key, the key protects data written from then on. Adding it, which can't be undone, also turns off or changes some features across the organization, so tell your users which features changed.